**Tester is on the list. What permissions does he need on his side, and may he point the link at our own company's org?**

For Linked billing (beta, Claude API), a test user links an organization in which they hold the Admin or Billing role. Until the app is live, that organization can be the one that owns the app, so yours qualifies if he has one of those roles there.

One exception matters. If Anthropic has limited your organization to billing customers, a link to the owning organization works only while the app's status is **Testing**. After you publish the app, requests billed through that link get `linked_billing_required`. In that situation, don't plan on the self-link once the app is published.